To get Claude's research plugins for analyzing data and searching the literature, a subscriber on the Pro, Max, or Ultra plan sits down at a computer and goes to claude.ai/science, where the Claude Science plugins are added. Later changes follow the same route: whenever that subscriber wants to add another Claude Science plugin or manage existing ones, the work is done from a computer at claude.ai/science.